A senior reviewer had an hour to mark up a colleague's upbeat draft on a company and wanted criteria beyond personal taste. The usage notes of the initiating-coverage report template, part of the equity-research plugin in Anthropic's `anthropics/financial-services` repository, supply four. All data points need citations and sources. The report is always proofread for accuracy, especially its financial data and calculations. Positive and negative aspects are both presented objectively, for balance. Specific data and examples are used in place of generic statements, a rule the template labels "Specific > Generic". Working from those points, the reviewer flagged figures without sources, recomputed the margins, asked for a fair treatment of the company's weaknesses, and circled each vague claim that needed a number or an example.